Claude Cowork is the Anthropic product that, in 2026, brought Claude Code's agent capability to the desktop for people who are not developers. Anthropic's deployment guide describes its users as "everyone else at your company" and names analysts, lawyers, account executives, product managers, marketers and more. Claude Code had put an agent at the command line for developers in 2025.